Claude Opus 5.5 reliably reads the small text and diagram labels on a photographed or scanned textbook spread, meaning two facing pages captured in one image. Because of this, a user in Claude Cowork can attach the full spread as it is. Cropping the image down to the particular section of interest is not needed before asking for a slide deck or reading handouts.